IPv4 is the only IP version that the proxy of a Claude Enterprise MCP tunnel uses when it connects to MCP servers. The proxy is the part of the tunnel stack that opens those connections, and it does not reach a server over IPv6. An IPv4 address is necessary but not sufficient, since the address must also lie in an allowed range, which by default means one of the RFC 1918 private ranges.